Grants in self-hosted Claude Managed Agents are short-lived JWTs that your server signs and exchanges at an authorization server for OAuth access tokens, under the beta workload authorization grants feature. A rollback can open a way for an MCP server to offer an agent token there in place of a grant. To prevent that, make sure that no authorization server's issuer URL or token endpoint appears in the older release's `agent_identity.direct.audiences`.